The cold-start-interview skill in Anthropic's regulatory-legal plugin (claude-for-legal repository) tells Claude to offer two standalone documents built from interview answers. If the user did not upload materiality criteria, Claude offers a materiality rubric, covering immediate vs. digest vs. FYI with the user's examples, "so the team reads the same calibration." If the user did not upload a policy index, Claude offers a policy-ownership index formatted "so a new GC or compliance hire gets the landscape on day one." Both contain the content just captured.